**Q: Our config audit flagged two old models, Claude Opus 3 and Claude Haiku 3.5. Both died around the new year, right?**

Only one did. Claude Opus 3 (`claude-3-opus-20240229`) was retired on January 5, 2026, and all requests to it return an error. Anthropic recommended upgrading to Claude Opus 4.5, which offered significantly improved intelligence at a third of the cost. Researchers can request ongoing API access to Claude Opus 3 through the External Researcher Access Program. What happened to Claude Haiku 3.5 on December 19, 2025 was a deprecation announcement. Its retirement came on February 19, 2026, when requests on the Claude API began returning an error while the model remained available on Amazon Bedrock and Google Cloud. Claude Haiku 4.5 was its recommended upgrade.